**Getting a clean shell session during Claude API tool use**

A fresh shell keeps none of the old session's running processes, environment variables or working directory. To reach that state, an application that executes shell commands for Claude takes three steps. First it kills the current shell process, next it launches a replacement, and finally it sends Claude a `tool_result` block confirming that the restart happened. The trigger for this sequence is a `tool_use` block from the bash tool, `bash_20250124`, with this JSON input:

```json
{"restart": true}
```